**When the earnings-analysis skill finishes, what do I actually receive?**

Step 16 of the earnings-analysis skill in Anthropic's anthropics/financial-services repository tells Claude to deliver a DOCX file with this name pattern:

```
[Company]_Q[X]_[Year]_Earnings_Update.docx
```

You also get all PNG/JPG chart files for reference and, optionally, an updated XLS model if one is maintained. A template shapes the brief summary you receive: the result (BEAT / INLINE / MISS) with revenue and EPS figures, three key takeaways, updated vs. prior fiscal-year revenue and EPS estimates, the rating (MAINTAINED / RAISED / LOWERED), and the new price target beside the prior one, with upside.